A contractor, Leila, has one afternoon to fix a bug in `packages/api/`. The cause turns out to be in the neighboring `packages/shared/` folder. She would rather not touch the client's configuration files for a single job, and her fallback plan is to copy the shared files into her own folder temporarily.

Copying is unnecessary. Claude Code's `--add-dir` flag grants access to another directory at runtime, with no settings to edit. From `packages/api/` she launches:

```bash
claude --add-dir ../shared
```

Claude can now read and edit files in `packages/shared/` as well as in the directory she started from. Claude Code also has an `/add-dir` command that adds a directory. With either the flag or the command, the added directory's skills load, while its CLAUDE.md and `.claude/rules/` files load only if the `CLAUDE_CODE_ADDITIONAL_DIRECTORIES_CLAUDE_MD` environment variable is set.